After chatting about an evening routine, a smart-home user tells the assistant to dim the lights, lock the doors, and set the thermostat. The developer wants `claude-sonnet-5-5` to call those tools within the same conversation rather than in a fresh one.

The chat already runs through the SDK helper for message threads, a beta feature (header `message-threads-2026-08-12`) that keeps the conversation on the server. That helper can create the SDK's beta tool runner on its own thread:

| SDK | Call |
| --- | --- |
| Python | `thread.tool_runner()` |
| Ruby | `thread.tool_runner` |
| TypeScript, Java | `thread.toolRunner()` |
| PHP | `$thread->toolRunner()` |
| C# | `thread.ToolRunner(tools)` |
| Go | `thread.NewToolRunner(tools)` |

C# and Go take the tools as an argument. Because the helper refuses a turn that changes `tools` once the thread has a response, the home-control tools should be in the thread from its first request.